Five areas of marketing know-how are packaged as skills in one of Anthropic's knowledge-work plugins. Writing templates and practices sit in `content-creation`, campaign frameworks in `campaign-planning`, and voice and style guidance in `brand-voice`. Competitor research methodology belongs to `competitive-analysis`, while metrics and reporting templates belong to `performance-analytics`. Together these five make up the skill set of the Marketing plugin.